No cache entry is stored for the unmarked blocks that lead up to a marked block in a Claude API prompt, however stable their content is. The request stores one entry per marker: a hash of everything from the start of the prompt through the marked block. To get an entry written at a particular position, place `cache_control` on the block there, since prompt caching writes only at these breakpoints.